`.amount("25")` on a `BetaMonetaryAmount` builder sets twenty-five cents, not twenty-five dollars, when the value is used as the budget of a Claude Managed Agents (beta) session. The Anthropic Rust SDK takes this amount as a string of cents, so a $25.00 cap needs `"2500"`:

```rust
use anthropic::types::beta::{BetaCurrency, BetaMonetaryAmount};

let cap = BetaMonetaryAmount::builder().amount("2500").currency(BetaCurrency::Usd).build();
```

The `.currency(BetaCurrency::Usd)` call names US dollars as the currency, but it does not change the unit of the number. By the same rule, `"500"` is $5.